**Q: The MCP pagination examples I've seen have only `cursor` in `params`. So follow-up page requests can skip the metadata?**

They can't. Those examples are shortened for brevity. In Model Context Protocol (MCP) specification version 2026-07-28, every request MUST include the required `_meta` fields, and that covers paginated list requests too, whether it's the first `tools/list` call or a later one that carries a cursor. `_meta` is the request metadata, with fields such as these:

- `io.modelcontextprotocol/protocolVersion`
- `io.modelcontextprotocol/clientInfo`
- `io.modelcontextprotocol/clientCapabilities`

If you copy a short example that shows only `cursor`, add the required `_meta` fields to it.